**A new plugin is stored but members do not get it**

With content scanning on in a Claude Enterprise organization, a plugin added to a marketplace for the first time may be saved by the synchronization and still be kept from members. One cause is files that the scan is unable to check, which leave the scan in the `errored` state. An existing plugin behaves differently: when the synchronization detects the problem, it skips the update and members keep the version they were already served. The Plugins API's marketplace validation runs no scan, so its report lists no error for these files.